**Will Claude Code on Windows stop an `rm` of my home folder?**

*Question:* I heard Claude Code now blocks deleting your home directory on Windows. So I'm fully covered however the command gets run, right?

*Answer:* No, the protection is narrower than that. Claude Code 2.1.348 (December 15, 2026) added a Windows check that refuses an `rm` of your home folder when it is typed directly in a Git Bash command. Three routes are outside the check: an `rm` inside a script, one wrapped in `bash -c`, and a deletion run through PowerShell. Keep reviewing those kinds of commands yourself before they run, because this check will not refuse them.